Every turn of a conversation sent to Claude on Google Cloud's Vertex AI records who the turn came from and what it says. With the Anthropic Python SDK, you write each turn as a Python dictionary inside the `messages` list of `client.messages.create`. The actual text goes under the key `content`, and the speaker goes under the key `role`, which takes `"user"` for human-written input or `"assistant"` for Claude's own output.

```python
messages=[
    {"role": "user", "content": "What is quantum computing?"}
]
```

The list above holds one dictionary, a question from a human.